**Zero user profiles means no exclusive-use checkbox**

At least one user profile has to exist before the Claude Console shows the checkbox for reserving a workspace for one customer, labeled **Use this workspace exclusively for one of your customers**. A platform offering Enterprise Frontier Safeguards (EFS) therefore creates that customer's profile first, using the API if **Add user profile** isn't available. A checkbox that stays hidden afterward is a question for the Anthropic account team. Separately, a **Programs** page lacking **Configure** is a reason to verify your EFS access.